# Gained, kept and changed: sorting the effects of leaving Amazon Bedrock

A migration from Amazon Bedrock, where AWS runs Claude, to Claude Platform on AWS, where Anthropic runs it, has effects of three kinds.

**Gained.** Access to new models and features is typically same-day, within the platform's feature limitations. Agent Skills generate PowerPoint, Excel, Word and PDF documents, and code execution runs in a sandbox that Anthropic manages. More Claude API beta features open up through the `anthropic-beta` header, again within those limitations. Teams also get the Claude Console for quota visibility and usage analytics, plus direct support from Anthropic.

**Kept.** AWS IAM with SigV4 is still a way to authenticate. AWS still issues the invoice, and AWS commitment retirement continues to apply. One constraint carries over as well: Covered Models, a group of models with a data retention requirement that includes Claude Opus 5.6, have that requirement on both platforms, so switching in either direction does not lift it.

**Changed.** Two roles shift even though AWS stays in the picture.

| Item | Amazon Bedrock | Claude Platform on AWS |
| --- | --- | --- |
| Billing channel | Native AWS service | AWS Marketplace |
| Data processor for inference | AWS; Anthropic retains no inference inputs or outputs | Anthropic, as an independent data processor |

Pricing agreements belong to none of the three groups until someone acts on them. Negotiated discounts and AWS Marketplace private offers don't transfer automatically between the platforms. An Anthropic account representative sets up commercial terms for Claude Platform on AWS.